An escape-room design assistant sends Claude's thinking blocks back on every request. A summary of the session finishes on another thread, and the developer plans to hold it until the designer closes the current puzzle, several turns later.

Background compaction on the Claude API (beta `compact-2026-09-04`, select models) calls for prompter timing. The swapped history should be sent on the first request after the compaction block arrives, so that thinking produced while the summary was being written stays valid. A check at the top of each turn achieves this in Python:

```python
if pending is not None and pending.done():
    swap_in(history, pending.result(), sent)
    pending = None
```

`pending` is the summary request's `Future`, `sent` is the number of messages it held, and `swap_in` replaces those messages when `stop_reason` is `"compaction"`. On a model with preserved thinking, the conditions for kept thinking must also hold.